**Q: Signing a Modernization Brief from the code-modernization plugin means approving the entire plan at once, correct?**

No. The brief, which is the phased plan that the plugin's `/code-modernization:modernize-brief` command writes to `MODERNIZATION_BRIEF.md`, lets the approver choose between two scopes. Its last part, section 8, is the Approval Block, and it has this form:

```
Approved by: ________________  Date: __________
Approval covers: Phase 1 only | Full plan
```

The first line has blanks for "Approved by" and "Date". The second line, "Approval covers", offers either "Phase 1 only" or "Full plan". An approver can therefore sign for just the first phase, which the brief treats as a pilot, or for the whole sequence of phases.